**`kubectl apply` accepted my NetworkPolicy for the Claude Code self-hosted Agent Proxy. How do I know it's really doing its job?**

Test it once the proxy's pod is ready, and look for three results. First, the `API:` line of the `doctor` command passes when you run it in the proxy's container. Second, a runner pod can connect to the proxy's Service on port 8443, while a pod in another namespace can't. Third, the proxy's container can't connect to the Kubernetes API, to a host in each range that you blocked, or to any address of its own node.

If any check fails, fix the policy and apply it again. When the node's address still answers, look at your network plugin's settings, because some plugins let a pod reach its own node.